A principal at a fund backing young companies receives quarterly updates in every format imaginable, some thin and some disorganized, and she cannot line the businesses up side by side. Anthropic's guide "The AI Investment Firm" identifies this as the distinctive process for venture and growth investors: "Turning sparse, messy company data into a comparable view." Its recommended places to start with Claude are sourcing, founder and market diligence, and portfolio KPI roll-ups, where key performance indicators from across the portfolio are gathered together. For the principal, the roll-up is the closest match to her problem, while sourcing and diligence cover the work of finding and assessing new investments. The guide chooses starting points according to where a firm's people spend their hours.